**`trajectory/scores.tsv`**

`trajectory/scores.tsv` is the cross-round view in the `/claude-api hillclimb` workflow, which improves a Claude-powered app through rounds of changes scored on a fixed eval. It has one row per case and one column per round, and each cell is that case's mean score on the primary metric. The report builder derives it from the per-round `results.jsonl` files, identically in its full and lite versions. The eval runner doesn't write the file, so it can't drift from the results.